**Worked example: removing two settings from one Plugin in the Claude Plugins API**

An administrator at a Claude Enterprise organization manages the organization-owned Plugin `plugin_01JyHfbRkZvD1gW7oTqXc3Ne`. (The Plugins API is closed to Claude Platform (Claude Console) organizations and to organizations with HIPAA readiness enabled.) The Plugin has an organization-wide installation setting, and one RBAC Group, a group of members, has its own setting too. She removes both through the Remove Plugin Installation Setting endpoint, one request after the other.

**First request: the group.** The `plugin_id` path parameter takes the Plugin's ID with its `plugin_` prefix. For `target` she supplies the group's ID, which is prefixed `rbac_group_` and stored in `GROUP_ID`:

```
DELETE /v1/organizations/plugins/plugin_01JyHfbRkZvD1gW7oTqXc3Ne/installation_settings/$GROUP_ID
```

Once it succeeds, the group's members fall back to the organization-wide setting or to the settings of their other groups.

**Second request: the organization.** Here `target` is the literal `organization`, not an ID:

```
DELETE /v1/organizations/plugins/plugin_01JyHfbRkZvD1gW7oTqXc3Ne/installation_settings/organization
```

The 200 response is a `DeletedPluginInstallationSetting` object. In place of an ID it gives the Plugin and the target: `plugin_id` is `plugin_01JyHfbRkZvD1gW7oTqXc3Ne`, `target` is the `PluginInstallationTarget` value `{"type": "organization"}`, and `type` holds its fixed value, `plugin_installation_setting_deleted`. The Plugin now uses its marketplace's default installation setting.

**Repeating the second request.** Sending it again returns 404, because a Plugin that inherits its marketplace's default holds no `organization` setting of its own.